# Prompt caching in the Message Batches API

The Message Batches API handles large volumes of Claude Messages requests asynchronously at a 50 percent cost reduction. It also supports prompt caching, in which content marked with a `cache_control` block can be reused by other requests. A request that reuses such content scores a cache hit. Caching can lower both the cost and the processing time of batch requests, and its pricing discount can stack with the batch discount, so using the two features together gives greater savings.

## Why hits are best-effort

Requests in a batch are processed asynchronously and concurrently. For that reason, the Message Batches API provides cache hits on a best-effort basis rather than as a guarantee. Typical hit rates run from 30 percent to 98 percent, and a workload's place in that range depends on its traffic pattern.

## What raises the likelihood of a hit

Three practices help:

1. **Identical markers.** Every Message request in the batch should carry the same `cache_control` blocks, such as `"cache_control": {"type": "ephemeral"}` on a shared text block.
2. **Steady traffic.** Cache entries have a 5-minute lifetime. A continuous stream of requests keeps them from expiring.
3. **Shared content.** Requests should be structured to have as much cached content in common as possible.

Consider a batch that asks many questions about one novel. Each request holds the same system instructions and the same full text marked with `cache_control`, and each has its own question in the user message. That layout follows the first and third practices, while the second depends on how steadily the requests flow.